**More test cases or more repetitions?**

A team holding out 25 cases from a Claude app's eval, each run twice, should expect roughly ±14 points of uncertainty at 95% confidence on a binary pass rate. Doubling the held-out set to 50 cases, still run twice, brings that to about ±10. Raising the repetition count works on the same quantity, so the team can choose either lever after seeing the figure for its own set. The approximation behind these numbers is `1/sqrt(n·reps)`.